**Bedrock direct in Claude for Microsoft 365**

Bedrock direct connects the Claude add-in for Excel, PowerPoint, Word, or Outlook straight to Amazon Bedrock. A user signs in with their Microsoft work account. The add-in takes that user's Microsoft Entra ID token, uses it to assume the AWS role that the admin configured, and then calls Amazon Bedrock. Because the Entra ID token is exchanged for the role, the user needs no separate AWS credentials.